**Checking a Claude Code mod without starting a session**

Before loading a mod (an event-handling plugin for Claude Code v2.1.287 or later), you can learn from your shell what Claude Code will read from it. No session opens and none of your code executes. The manifest gets checked, and the hooks module's source goes through the static analysis that also happens at load time. Output containing `✔ Validation passed` means both checks succeeded. Give the mod's directory to `claude plugin validate`:

```bash
claude plugin validate ./first-mod
```